"No silent supplement" is a rule in the `/demand-draft` skill of Anthropic's litigation-legal plugin. When the configured legal research tool returns few or no results for an authority the demand letter needs, Claude is told to report what was found and stop, without filling the gap from web search or model knowledge unasked. It offers four options: broaden the query, try a different research tool, search the web (results tagged `[web search — verify]` and checked against a primary source), or leave the `[CITE:___]` placeholder. A lawyer decides whether to accept lower-confidence sources.